# Decision guide: do Inference hooks fit the job?

Inference hooks send governed prompts from Claude products to an AI security server, an HTTPS service run by the organization or its security vendor, and wait for its verdict before inference.

## First, check eligibility

- **Claude Enterprise organization:** available. Setup needs the `organization:manage` permission, which belongs only to the Owner and Primary owner roles.
- **Claude Platform organization (API access through the Platform):** out of scope.
- **Amazon Bedrock or Google Cloud:** not available.

## Then match the goal

| Goal | What the server does |
| --- | --- |
| Data loss prevention (DLP), the most common deployment | Passes the transcript to a DLP scanner and denies prompts that contain regulated or classified material |
| Sensitivity label checks | Allows or denies an uploaded file by its Microsoft Purview sensitivity labels (MIP labels) |
| Real-time transcript archival | Stores each transcript on arrival and always returns `allow` |
| Prompt telemetry | Measures how the organization uses Claude, at the moment of use |
| Policy engine | Applies the organization's own rules, such as model allowlists, project-scoped restrictions or working-hours controls |

Label checks rely on file checks, which are in beta and cover some claude.ai uploads. They work with **Send file content** off, the setting that would otherwise deliver the whole file to the server.

Archival is the push-based choice: Anthropic calls your server. The alternative is to poll the Compliance API, which retrieves activity, chats and transcripts after the fact.

## Know when the answer is no

A design that masks part of a prompt and forwards the remainder to Claude can't be built on Inference hooks. The server chooses between allow and deny, with no option to rewrite or redact.